**Email to a product manager: what we can promise on the roadmap slide**

Hi Dana,

You asked which items on the slide are safe to commit to, given that we call Claude through Claude Models on Google Cloud (Google managed), the offering that Google operates in Agent Platform.

**Mythos.** Please add a caveat. Claude Mythos 5.2, 5.1 and 5 have IDs (`claude-mythos-5-2`, `claude-mythos-5-1`, `claude-mythos-5`), yet all three are under limited availability. Claude Fable comes in the same three versions, as `claude-fable-5-2`, `claude-fable-5-1` and `claude-fable-5`, and isn't listed with that label.

**Mythos Preview.** Remove it unless we have been invited. It is a research preview, and this offering provides it to invited customers. Project Glasswing (anthropic.com/glasswing) has the background if anyone asks.

**Features.** The bullets for structured outputs, citations, thinking and prompt caching can stay, since the offering supports all four along with the Messages API itself. Mark Resumable Messages as beta. The fast mode bullet needs the words "on supported models", because it doesn't apply to every model. For the items under "exploring", I will read each feature's documentation page, which states whether this offering supports it. The features named above aren't the full set, so a missing name settles nothing.

**Dates.** The model retirement row can't come from the Claude API schedule. Lifecycle dates here are Google's to set, and they may not match. I will pull current retirement dates from Google Cloud's "Anthropic Claude models on Agent Platform" page.

Thanks,
Ravi